**Q: We've been automating Claude Code for a while with our own cron jobs and a couple of MCP servers. What do routines actually change for a team like ours?**

Your setup matches how Anthropic described the situation before routines: developers who used Claude Code to automate the software development cycle managed cron jobs, infrastructure and additional tooling like MCP servers themselves. Routines, introduced in research preview on April 14, 2026, are Claude Code automations configured once with a prompt, a repo and connectors. They ship with access to your repos and your connectors, so you can package up an automation and set it to run on a schedule or a trigger. The runs take place on Claude Code's web infrastructure.